A customer has sent a cloud vendor's counsel its own contract on how personal data will be handled. He must compare it clause by clause with what his team normally accepts and send back edits.

The `dpa-review` skill in Claude for Legal's `privacy-legal` plugin reviews a DPA (data processing agreement) term by term against the team's playbook:

```
/privacy-legal:dpa-review customer-dpa.pdf
```

The review is bi-directional, covering both the processor and the controller side, and the plugin auto-detects which direction applies. The same skill handles customer DPAs, where it defends operational flexibility, and vendor DPAs, where it protects data. The output includes proposed redlines and a policy consistency check. These are drafts, and he reviews them before anything is sent to the customer.